Letting a paused tool call proceed, or refusing it, takes one client event in Claude Managed Agents. The client states which call it means, gives a verdict of `'allow'` or `'deny'`, and may attach a reason when the verdict is a refusal. Those pieces are `tool_use_id` (the tool-use event's own `event.id`), `result` and the optional `deny_message`, which is used only alongside `'deny'`. The event that carries them is `user.tool_confirmation`. Here is a refusal in TypeScript:

```ts
await client.beta.sessions.events.send(session.id, {
  events: [{
    type: 'user.tool_confirmation',
    tool_use_id: event.id,
    result: 'deny',
    deny_message: 'Do not run this step yet.',
  }],
})
```